Does discarding old reasoning spoil the reasoning that remains? On the Claude API it does not, so long as the surviving `thinking` blocks are still consecutive in their original sequence. A client can cut from the start of the history, oldest first, cut from the end, or remove every block. What was removed is no longer available as reasoning, while the validity of the rest is untouched. These are the three permitted ways to leave out thinking under preserved thinking.